**Streaming through `parse` and compacting through an SDK option**

A Claude API application on `anthropic` 0.x for Python might stream by passing `stream=` to `parse`, configure compaction with `compaction_control`, and branch on a type test such as the one below. All three break on 1.x. The type test has to be retargeted, compaction moves to server-side compaction, and the streaming call is rewritten with `messages.stream()`.

```python
isinstance(result, Stream)   # breaks on 1.x
```